**Telling a Bedrock session where its built-in tools run**

The built-in tools of a Claude Managed Agents session on Amazon Bedrock (beta) run in a sandbox, and the create request identifies that sandbox by ARN. A valid value starts with `arn:`, uses only printable ASCII, stays within 2048 characters, and has no `#` and no spaces. The required body field of `POST /anthropic/v1/sessions` that carries it is `environment_id`.

```json
{
  "agent": "<agent ID>",
  "environment_id": "arn:<rest of the sandbox ARN>"
}
```